A unified Claude pilot is an optional step for a Claude Enterprise admin before widening access to unified Claude, which combines chat and Claude Cowork. A small set of members gets it first, and their usage is analyzed to extrapolate numbers for the wider organization. The suggested approach is to monitor usage and gather feedback for two weeks, then expand in waves. The pilot group should look like the organization: a mix of functions, and members who have used Cowork alongside members who haven't.